**My understanding is that `/pdf-viewer:annotate` goes through a document in stages and lets me check Claude's markup as it goes, rather than dumping everything at once. Is that right?**

Yes, that is how it works. In the PDF Viewer plugin from Anthropic's anthropics/knowledge-work-plugins repository, `/pdf-viewer:annotate` is a collaborative walk through the document. Claude proposes and applies markup section by section, and the markup can be highlights, notes and stamps. You review each batch in the plugin's interactive viewer. Someone marking up a contract, for example, would see one section's highlights and notes on the page and review them as a batch.